**Itinovo Crm (connector)**

Itinovo Crm is the connector included in the itinovo CRM plugin, which is listed in the Claude marketplace. It connects to api-crm.itinovo.com. The plugin itself lets users work on itinovo, a CRM for travel agencies, tour operators and DMCs, by talking to Claude, and its listing shows the connector alongside skills such as import-clients and offer-to-template.